Review and payment always take place on supraise.com, and only then does Supraise order the item from the retailer. No purchase is completed within Claude itself, even though Claude is where the user searches for products and sees them. That division between the chat and the website is how the Claude plugin Shopping by Supraise handles buying.